Opus, Sonnet and Haiku models supported by Claude Managed Agents (beta) have these IDs:

- **Opus:** `claude-opus-5-6`, `claude-opus-5-5`, `claude-opus-5`, `claude-opus-4-8`, `claude-opus-4-7`, `claude-opus-4-6`, `claude-opus-4-5-20251101`
- **Sonnet:** `claude-sonnet-5-6`, `claude-sonnet-5-5`, `claude-sonnet-5`, `claude-sonnet-4-6`
- **Haiku:** `claude-haiku-5-5`, `claude-haiku-4-5-20251001`

The model is set on the agent definition, in the same field that a Messages API loop uses. Fable and Mythos models are supported too and are not shown here.